# Bare Numbers Versus Visible Reasoning in Reorder Advice

Reorder advice can arrive as a lone quantity or as a quantity with its math attached. The inventory-planner skill in Anthropic's small-business plugin requires the second form, both for ordinary lines and for orders that miss a vendor's minimum.

| Situation | What the skill rules out | What the skill asks of Claude |
|---|---|---|
| An item needs reordering | A bare "order 240" | A line that shows its work |
| The order is under the vendor's minimum and the vendor will not ship | Silently rounding the order up | Excess units, excess dollars and excess days of stock, all three every time, with the decision left to the owner |

**The ordinary line.** The skill's example template lists the item and SKU, the 28-day and 7-day velocities (units sold per day), stock on hand and inbound, days of cover, lead time plus buffer, status, the rate the order was sized on, the target, the order quantity with pack rounding, and the cost. The skill's reference gives a practical reason: an owner approves such a line in ten seconds because the reasoning is visible, while a bare number gets rebuilt by hand every time.

**The short order.** In the skill's sample message, the vendor Ferguson has a minimum of USD 1,000 and the order as sized comes to USD 888. Clearing the minimum takes one more case: 40 filters, USD 148, and about 10 extra days of stock at the 4.1/day rate. The owner is then offered three courses: order the extra case, hold the order until the next item comes due, or split it across two vendors.